A product manager for a garden-design assistant drafts a two-phase plan: this quarter, encrypt the Claude workspace with the company's own key; next quarter, perhaps move the same workspace to Legacy ZDR. Phase two is closed off by phase one. On Claude Platform, once a customer-managed key (CMEK) is attached, meaning a key the organization keeps in its own key management service and Anthropic encrypts its data with, the workspace can't switch to **Legacy ZDR**. The attachment is permanent, so the choice has to be made beforehand. Two more effects belong in the plan. A key turns off some features, so the team should check which ones before attaching. Attaching can also turn on Access Transparency for that workspace, and Access Transparency can't be turned off once it's on.